**How do I register a webhook URL for my whole Anthropic organization through the API?**

Send a `POST` request to `/v1/organizations/webhooks` on the Claude API. The full URL is `https://api.anthropic.com/v1/organizations/webhooks`. This call creates an organization webhook endpoint, which is a record of an HTTPS URL that Anthropic delivers selected events to.

The operation is in beta, so every request has to carry this header:

```
anthropic-beta: webhooks-2026-10-07
```

Leaving that header off produces a `404`. You also get a `404` until Anthropic has turned organization webhook endpoints on for your organization, and organizations with HIPAA readiness enabled can't use them. The JSON body needs `enabled_events` and `url`.